Adding a plugin marketplace in Claude Code under a name that is already in use, but from a different source, can replace the earlier marketplace. Beginning with release 2.1.284 on September 28, 2026, the user was told about the replacement and given the way to reverse it. That message comes from the command `claude plugin marketplace add`.